**`max_turns` and `timeout_seconds` in Claude Code plugin evals**

`max_turns` and `timeout_seconds` are the two limits a `claude plugin eval` case places on a run (Claude Code v2.1.269 or later). `max_turns` caps the number of turns, with a default of `10` and a maximum of 200. Hitting that cap is recorded as a run error and usually lowers the score, so set it generously. `timeout_seconds` caps wall-clock time per run, with a default of `300` and a maximum of 3600.

```yaml
---
max_turns: 40
timeout_seconds: 900
---
```